**Switching thinking off in the Messages API**

*Short version: how do I disable Claude's thinking, and does it work everywhere?*

In the Messages API, adaptive thinking is on by default. To turn it off, send this setting:

```json
{"thinking": {"type": "disabled"}}
```

It doesn't work everywhere. The `disabled` value turns thinking off only on models that accept it.

The opposite case exists too. On a model where thinking is off by default, you request it explicitly:

```json
{"thinking": {"type": "adaptive"}}
```

A request with `adaptive` works both on models that think by default and on models that think only when asked. With it, Claude determines for each request whether to think and for how long.